An engineer's inventory agent looks up products one at a time to build a summary, and he wants a pattern for doing the whole job in one pass. The `weekly-report` skill in StockPilot, the Code with Claude 2026 workshop project in Anthropic's anthropics/cwc-workshops repository, shows one way to instruct Claude.

Its first instruction is to generate the report by "writing one Python script via code execution" that reads the CSV files and emits markdown. It then adds a prohibition: "Do not make per-SKU tool calls." A SKU is one product entry in the inventory.

The skill spells out the shape of the script in three steps. It loads the CSVs once, computes everything, and prints the markdown. The stated reason is that the CSVs are large, with stock_levels at about 67k rows.